**Decision Guide: Matching a Zoom Meeting SDK Symptom on Android to Its Checks**

The partner-built Zoom plugin for Claude carries an Android troubleshooting guide for the Zoom Meeting SDK. The questions below lead from a symptom to the checks that the guide recommends.

**Does initialization succeed while the join fails right away?** Look at the credentials and meeting details. Verify signature freshness and role correctness, and make sure the meeting number and passcode are the exact values. Then confirm that the auth path agrees with the path being used to join or start, attendee versus host.

**Does the sample run while your own app fails?** Compare manifest permissions and the rules for ProGuard/R8, the Android code-shrinking tools. Compare the Gradle build's dependency graph for collisions as well. Lifecycle ownership also needs confirming, including the handling of Activity recreation, where an Activity is an Android screen component.

**Is the trouble an unstable custom UI?** Before anything else, validate parity with the default UI. After that, re-check how event registration is ordered before rendering operations, and add guards for null or late user stream references.

**Did the app break through version drift?** Pin the SDK version and rebuild against it. Go back to the API reference map for interfaces that have been renamed. Once an upgrade has been made, the guide says to test the breakout, raw data and advanced feature modules again.